`ant apply agents environments` provisions the assistant-ui × Claude Managed Agents quickstart and requires the `ant` CLI at 1.30 or later.

```bash
ant apply agents environments
```

It creates one environment (cloud, with pandas preinstalled) and one agent (opus, a spreadsheet-analyst prompt, bash set to `always_ask`, and the `show_chart` custom tool). The IDs of both are written to `claude-lock.json`. Because the app reads that file, there is nothing to paste by hand.